Seven built-in tools on and URL fetching off is a setup that a Python developer can declare at the moment the agent is created. In Claude Managed Agents (beta), the `tools` argument carries an `agent_toolset_20260401` entry whose `configs` list sets `"enabled": False` for `web_fetch`. That argument, along with a name and a model such as `claude-opus-5-6`, goes to the Python SDK method `client.beta.agents.create`:

```python
agent = client.beta.agents.create(
    name="Refactoring Agent",
    model="claude-opus-5-6",
    tools=[{"type": "agent_toolset_20260401",
            "configs": [{"name": "web_fetch", "enabled": False}]}],
)
```